Adaptive thinking, the mode in which a Claude model decides how much to think and the effort parameter steers it, is always on for three current models. Claude Fable 5.2 pairs it with a default effort of `high`, while Claude Opus 5.6 and Claude Sonnet 5.6 pair it with `medium`. Claude Haiku 5.5 supports adaptive thinking as well and defaults to `medium`. These defaults are the ones used on the Claude API.